**Q: We use Claude Models on Google Cloud (Anthropic managed). I figured the Rate Limits API only works against Anthropic's own endpoint, so we're out of luck. True?**

Not true. On Claude Models on Google Cloud (Anthropic managed), you can call the Rate Limits API endpoints that read limits, so you can retrieve configured rate limits from code.

Two parts of the request change. Send it to that platform's base URL in place of `https://api.anthropic.com`, and authenticate with that platform's credentials in place of an Admin API key. This availability applies to the endpoints that read limits, which is the side of the API that a gateway uses to stay in sync with current values.